Support staff at a pet-boarding software company need a saved reply for one situation: a kennel accepted the app's updated permissions, the server answered with a 5xx error, and the kennel's daily pet report cards stopped generating.

The app uses Linked billing (beta) on Claude Platform, which charges Claude API requests to the kennel's Claude organization. When the code exchange for a change of scopes fails with a 5xx response, the earlier connection might already have ended, and customer-billed requests are refused until a new exchange succeeds. Recovery has at most two steps, in this order:

1. Send the customer to approve again, with the new scopes.
2. If that exchange returns `invalid_grant`, unlink the customer and have them link again.

The saved reply therefore asks first for another approval by someone with the Admin or Billing role. Unlinking follows only on `invalid_grant`.